**Cookbook entry: one Python helper for counting Claude tool and image prompts**

*Problem.* You want input-token counts for two kinds of prompt on any model you might deploy.

*Solution.* Wrap `client.messages.count_tokens` from the Claude Python SDK and pass the model ID in.

```python
import base64
import anthropic

client = anthropic.Anthropic()

def count_tool_prompt(model):
    weather = {
        "name": "get_weather",
        "description": "Get the current weather in a given location",
        "input_schema": {
            "type": "object",
            "properties": {"location": {
                "type": "string",
                "description": "The city and state, e.g. San Francisco, CA",
            }},
            "required": ["location"],
        },
    }
    return client.messages.count_tokens(
        model=model,
        tools=[weather],
        messages=[{"role": "user", "content": "What's the weather like in San Francisco?"}],
    ).json()

def count_jpeg_prompt(model, jpeg_bytes):
    image_data = base64.standard_b64encode(jpeg_bytes).decode("utf-8")
    return client.messages.count_tokens(
        model=model,
        messages=[{"role": "user", "content": [
            {"type": "image", "source": {"type": "base64", "media_type": "image/jpeg", "data": image_data}},
            {"type": "text", "text": "Describe this image"},
        ]}],
    ).json()
```

*Expected values.* On `claude-opus-5-6`, Anthropic's run of the weather request, whose client tool definition travels in `tools`, reported 403 input tokens. Its sample JPEG with the same caption request reported 1028. A different picture will give its own count.

*Valid `model` values.* The Claude API counts tokens for all active models, including:

- Sonnet: `claude-sonnet-4-6`, `claude-sonnet-5`, `claude-sonnet-5-5`, `claude-sonnet-5-6`
- Opus: `claude-opus-4-5-20251101`, `claude-opus-4-6`, `claude-opus-4-7`, `claude-opus-4-8`, `claude-opus-5`, `claude-opus-5-5`, `claude-opus-5-6`
- Haiku: `claude-haiku-4-5-20251001`, `claude-haiku-5-5`
- Mythos: `claude-mythos-preview`, `claude-mythos-5`, `claude-mythos-5-1`, `claude-mythos-5-2`
- Fable: `claude-fable-5`, `claude-fable-5-1`, `claude-fable-5-2`

*Discussion.* The image helper builds `content` as a list with two blocks, and `data` must be the base64 text as a string, which is why the encoded bytes are decoded as UTF-8. Should you extend it so the embedded image block carries `"oversized_image": "error"`, expect the counter to behave like the Messages API: an image that message creation would turn away under that setting is turned away when counted as well.